A developer who wants a server process to take part in Zoom meetings, capture raw audio and video, transcribe what is said or automate meeting work with AI needs a bot that runs with no user interface. Guidance for that kind of bot, built on the Zoom Meeting SDK for Linux, is packaged as a Claude skill called `meeting-sdk/linux`. It ships inside the Zoom plugin, one of the partner-built plugins in the anthropics/knowledge-work-plugins repository on GitHub.